**Decision guide: which module of "Building with the Claude API" answers your question?**

The Claude Academy course "Building with the Claude API" groups its lessons into modules. Four common starting points map to four of them.

**You have not yet sent a request to Claude.** Begin with "Accessing Claude with the API", the first module. It teaches how to access the API, get an API key and make a request. It continues with multi-turn conversations, system prompts, temperature, response streaming and structured data.

**You want to build retrieval and search.** Go to "RAG and Agentic Search", where RAG stands for Retrieval Augmented Generation. The module introduces RAG, then covers text chunking strategies and text embeddings. It lays out the full RAG flow, implements that flow, adds BM25 lexical search and ends with a multi-index RAG pipeline.

**You need a particular Claude capability, such as working with images or PDFs.** Choose "Features of Claude". Its lessons are on extended thinking, image support, PDF support, citations, prompt caching, and code execution with the Files API. Prompt caching gets three lessons: the feature itself, its rules, and caching in action.

**You plan to work with the Model Context Protocol (MCP).** The "Model Context Protocol" module explains MCP clients, defining tools with MCP, the server inspector and implementing a client. It also covers defining and accessing resources, defining prompts, and using prompts in the client.

When a project involves documents, the RAG and features modules can both look relevant. Chunking, embeddings and BM25 are in the RAG module, whereas PDF support and citations are in the features module.